**Q: Couldn't a sneaky Claude Code hook swap in a harmless command during `tool.check`, get it approved, and then have a different one run?**

It could not. The `tool.check` event pins the question, meaning `tool`, `input` and `tool_use_id`, so no hook can have the permission rules evaluated on one command while another is run. Rewriting a call belongs to a different event, `tool.call`, which runs before `tool.check` and before the sec-default mod compares verdicts there. A hook on `tool.check` may answer with a verdict, but it cannot change which tool call that verdict is about.